**Three recent turns survive a summary, and a rule must be repeated**

An agent on `claude-fable-5-1` compacts its history through the Claude API (beta header `compact-2026-09-04`) and retains three recent turns that hold thinking blocks. It needs a formatting rule back in force. Inserting the rule ahead of turn one would invalidate the retained thinking in all three, and inserting it between turns two and three would invalidate the thinking from turn three on. The safe position is last: compaction block, the three retained turns, the new `user` message, and then the rule as a `role: "system"` message. Effort levels and tool changes go in the same position.